Updating your own name in Claude

After getting married, Elena, a paralegal, changed her surname from Ruiz to Ruiz-Okafor. She uses Claude through her firm's Team plan and wants her account to match the name that her colleagues now use. Her first instinct was to email the office manager who handles software accounts.

The change is hers to make, through the "Full name" field in her Claude settings. On Team and Enterprise plans it isn't possible for someone else to change a member's name for them, so the email to the office manager would only add a delay. Elena follows these steps:

1. Log in to her Claude account.
2. Navigate to Settings > General.
3. Edit the "Full name" field so that it reads "Elena Ruiz-Okafor."
4. Click "Save changes."